**`meeting.rtms_started`**

`meeting.rtms_started` is the webhook event that Zoom sends when an RTMS stream is ready for a meeting. As shown in the Zoom plugin's RTMS webhooks reference, its payload holds `account_id` and an `object` with six fields: `meeting_id`, `meeting_uuid`, `host_id`, `rtms_stream_id`, `server_urls` and `signature`. The `server_urls` value is a `wss://` WebSocket address.

```json
{
  "event": "meeting.rtms_started",
  "payload": {
    "account_id": "account_id",
    "object": {
      "meeting_id": "meeting_id",
      "meeting_uuid": "meeting_uuid",
      "host_id": "host_user_id",
      "rtms_stream_id": "stream_id",
      "server_urls": "wss://rtms-sjc1.zoom.us/...",
      "signature": "auth_signature"
    }
  }
}
```